The "does it run" check comes ahead of every deeper step in auditing an eval, a scored test suite for a Claude API application. It can be satisfied in either of two ways: run the eval once end-to-end on a handful of cases, or locate a recent results file. The check earns its place at the front because a surprising number of discussions about eval quality turn out to concern code that does not currently run.